**The `curl -x` probe for Claude Code proxy refusals**

This command tests the proxy after Claude Code reports that it refused the connection for artifact content:

```bash
curl -x http://proxy.example.com:8080 -I https://api.anthropic.com
```

First check the address and credentials in the proxy variable. Then run the probe from the shell you start Claude Code in, substituting your own proxy URL. On Windows PowerShell, run `curl.exe`. A probe that fails the same way means the proxy setup needs fixing first. A probe that succeeds means the refusal is specific to the artifact host, `*.frame.claudeusercontent.com`.